A candle maker wants her weekend post to show an old price next to a lower new one. Whether that wording can be used depends on her Shopify data. The social-content-engine skill, part of Anthropic's small-business plugin, allows a "was X, now Y" claim only when two conditions hold: the Shopify field `compare_at_price` exists for the product, and it is genuinely higher than the current price. The current price itself comes from `variants[].price`, which Claude is told to read fresh for every post that names a number. If `compare_at_price` is missing or not higher, the post does not make the comparison. The skill's gotchas file is strict about prices because a wrong one in a public post cannot be quietly fixed once people have seen it.